**Q: My team lead keeps asking whether the Abo Fles plugin actually saves us anything. Is there a way to see what the subagents cost in a session?**

The `/bill` command is built for that question. According to the Abo Fles listing in the Claude marketplace, it shows what this session's subagents cost in two forms. One is the unit index per model and side, where a side is a role that the plugin gives its agents, such as Analyse, Verify or Approve. The other is the real tokens and dollars. `/bill` also shows what Abo Fles saved versus running all of those subagents on one model, which is the comparison a team lead would be asking about. The figures cover the current session.